Checking the scripts, the reference loop and both versions of the support-desk example is possible without an API key, because the example is run offline in these tests. The command that does it is `python3 -m unittest discover tests`, the test suite of Anthropic's single agent loop kit, which is a starter kit on GitHub (anthropics/single-agent-loop-kit) for moving a system of subagents toward one agent loop.